# Reviving an old CA upload script for an MCP tunnel

Scripts that register CA certificates tend to run rarely, so one written against the earlier API for MCP tunnels on Claude Platform (research preview) may need attention before the next rotation. Work through it in three passes.

**Pass one: identifiers.** Search for `/v1/organizations/tunnels`, `mcp-tunnels-2026-05-19` and `org:manage_tunnels`. They mark the deprecated Admin API surface, which still responds during a migration window. Swap them for `/v1/tunnels`, `mcp-tunnels-2026-06-22` and `workspace:manage_tunnels`, the last being the scope of the Workload Identity Federation (WIF) token.

**Pass two: the request.** The request line and headers should now read as follows, with the body omitted here:

```
POST /v1/tunnels/{tunnel_id}/certificates
Authorization: Bearer <token>
anthropic-version: 2026-10-21
anthropic-beta: mcp-tunnels-2026-06-22
```

All three headers are required on this call and on every other Tunnels API call, and `<token>` stands for the WIF-exchanged token.

**Pass three: the input file.** Have the script inspect a self-issued CA before sending it. The upload is a single certificate in PEM encoding, at most 8 kB, and currently valid by date. It must have a critical `BasicConstraints` extension stating `CA:TRUE`, a `SubjectKeyIdentifier` extension, and a `KeyUsage` extension that includes `keyCertSign`.

One more check belongs before the upload: count the tunnel's active CAs. A tunnel holds no more than two at once. That second slot lets the new CA be active together with the outgoing one, which is how rotation happens without downtime.